Set Up Slack Channel is an endpoint of the beta Claude Tag API. It sets a Slack channel up for Claude Tag and returns the channel with its identifier. The request can include `settings`, and when it does, those settings are applied the way an update applies them.

```
POST /v1/organizations/claude_tag/slack_channels
```